The Sequence connector for Claude, which gives Claude access to Sequence billing and revenue data, has five key features in its Claude marketplace listing. They are named "Look up customers," "Track invoices," "Inspect billing setup," "Review credit notes" and "Report on revenue." Together they cover customer accounts, invoices, the way customers are billed, credit notes and adjustments, and invoiced revenue.